**Since upgrading my Mac to Tahoe, Cmd+Esc no longer does anything for Claude Code in VS Code. Did the extension drop that shortcut?**

The cause is macOS, not a change in the Claude Code VS Code extension. Starting with macOS Tahoe, the system's Game Overlay is bound to `Cmd+Esc` by default, which means VS Code never receives the keypress. You can hand the keys back by opening **System Settings > Keyboard > Keyboard Shortcuts > Game Controllers** and clearing the **Game Overlay** checkbox. If you would prefer to leave Game Overlay alone, assign the extension's `Claude Code: Focus Input` command a different key in the VS Code Keyboard Shortcuts editor instead.